The Domains list on the Organization and access page of a Claude Team or Enterprise organization is where admins specify which email domains may discover and join the organization through organization discovery. The organization owner's domain shows up there automatically. To allow another one, an admin clicks "+ Add domain" under Domains, verifies the domain, and toggles Discoverable on. Two kinds of domain are refused: personal email domains such as Gmail, and .edu domains.